**Pull request description: move the form-filling agent to the Computer Use toolset**

**What changes**

This branch replaces `computer_20251124` with `computer_toolset_20260801`, following the migration steps that Anthropic publishes for Computer Use on Claude Platform. The toolset's setup has several parts, and the commits are split along them: one for configs, one for member tools and one for batch actions. A fourth commit updates our result code, because results from this toolset carry a `toolset_name`.

**What stays out**

The repository also contains `skills-2025-10-02`. That identifier belongs to the Skills API, which has a separate documented migration, so it will get its own pull request.

**Where reviewers should look closely**

*Multiple tool calls.* The Claude API can return several tool calls in a single response, which is called Parallel Tool Use. I touched the function that assembles results, and parallel calls keep working only while the result-formatting rules are respected. Please compare that function with the rules and with the execution semantics of parallel calls. The API lets us disable parallel tool use, but this branch leaves it as it was.

*Caching.* The agent already uses two features with caching consequences. Context Editing, which clears content from the context, has an effect on the prompt cache, and Tool Search interacts with the cache too. I changed neither one here. Since the agent's tool setup is different after this merge, I would still like cache behavior compared before and after.

**Checks run**

- The form-filling scenarios pass on the new toolset.
- A test asserts that `toolset_name` is present on toolset results.
- A scenario with two tool calls in one response completes.